**A custom tool ran even though its call had already closed**

A person is reviewing a custom tool call when another client denies it or an interrupt arrives. This Python fragment of a simple Claude Managed Agents (beta) stream loop runs the tool anyway. `approved_by_user` and `call_tool` are your own functions:

```python
case "agent.custom_tool_use":
    match event.evaluated_permission:
        case "ask":
            approved = approved_by_user(event.name, event.input)
            # send user.tool_confirmation here
            if approved:
                result = call_tool(event.name, event.input)
                # send user.custom_tool_result here
```

A loop like this one also ignores confirmation requests for built-in and MCP tools, and it doesn't cope with restarts or lost streams. Production code in Python, TypeScript or Go can instead consider the SDK's tool runners, which handle reconnection.